A chief of staff oversees the product, people and marketing teams at a software company. She has to hand each one a first AI assignment along with a way to score it.

Anthropic's Claude Cowork deployment guide lists a first use case and success measures for all three. Product starts with PRD drafting from customer feedback and analytics, and the measure is time to first reviewable draft. HR starts with performance review drafting from rubric and manager notes, tracked by cycle completion rate and manager time per review. Marketing starts by going from campaign brief to asset draft against brand guidelines, tracked by concept-to-review time and rounds of revision.

Each assignment is a single, real deliverable that Claude produces against the team's actual files and systems. The guide chose them because they convert quickly into skills once a team has run them a few times by hand.